IP security and abuse contact lookup are two of the areas covered by ipgeolocation.io's official MCP server. Security is served by `check_security` and its bulk counterpart `bulk_security_check`, while abuse contacts are looked up with `get_abuse_contact`. These three tools are part of the IPGeolocation.io MCP Server, a plugin that can be added to Claude from the Claude marketplace on claude.com.